Ingrid is a solo founder building a writing tool on the Claude API. She plans a separate container of saved notes for each project and needs to set those containers up, browse them, edit them and put finished ones away.

The Claude API beta calls such a container a memory store, the resource under which individual memories are nested. Six endpoints manage the stores:

```
POST   /v1/memory_stores                             Create a Memory Store
GET    /v1/memory_stores                             List Memory Stores
GET    /v1/memory_stores/{memory_store_id}           Retrieve a Memory Store
POST   /v1/memory_stores/{memory_store_id}           Update a Memory Store
DELETE /v1/memory_stores/{memory_store_id}           Delete a Memory Store
POST   /v1/memory_stores/{memory_store_id}/archive   Archive a Memory Store
```

The path segment is `memory_stores` with an underscore, and `{memory_store_id}` is the ID of one store. Ingrid creates a store with `POST` on the base path and updates it with `POST` on its own path. For a finished project, archiving and deleting are separate requests.